**Q: As I understand it, AskUserQuestion handles one question per call, so a project setup command has to call it again for each setting. Correct?**

That is mistaken. AskUserQuestion, the tool Claude Code slash commands use to gather choices from the user, takes 1-4 questions per call. The "Multiple Configuration Questions" pattern relies on this. It is Pattern 2 in the interactive-commands reference of the command-development skill, in the plugin-dev plugin of anthropics/claude-plugins-official.

Its example asks four questions in one call, with the headers "Language", "Testing", "CI/CD" and "Features". The first three cover programming language, test framework and CI/CD platform. The fourth sets `multiSelect: true` so the user can pick several of Linting, Type checking, Code coverage and Security scanning, which means single-select and multi-select questions share the call. The command then processes all answers together to generate a cohesive configuration.